Packages from npm, PyPI, Cargo and other sources can be audited right inside a Claude chat, and with zero setup, according to the marketplace listing of one Claude plugin. That plugin is Socket, a dependency-scanning server that uses the Model Context Protocol (MCP). The three named sources are not the full set, since the listing follows them with "and more."